**We host three MCP servers behind one OAuth server. When a Claude Managed Agents agent is approved, should its token work on all three?**

Restrict the token's audience to the `resource` value from the token request. That parameter arrives alongside the workload authorization grant, the JWT Anthropic sends to identify the agent (beta, available by request), and it identifies the MCP server being accessed. Once every check on the grant passes, return a bearer token limited to that audience, and always include `expires_in` so that Anthropic can renew the token before it expires:

```json
{
  "access_token": "eyJhbGciOiJSUzI1NiIs...",
  "token_type": "Bearer",
  "expires_in": 300,
  "scope": "tickets:read"
}
```

Leave a refresh token out of the response.